Six or more months as a Member, with sustained and high-quality contributions, is the first thing a would-be Maintainer of the Model Context Protocol (MCP) project must show. The candidate also links to leadership in a Working Group, an Interest Group, or significant initiatives, and provides evidence of placing MCP's interests above those of an employer or organization. A deep grasp of MCP's vision, roadmap and design principles is expected, and security and governance onboarding must be done or scheduled. SEP-2148, the MCP Contributor Ladder created 2026-01-15, collects these in its Maintainer Nomination Checklist.